**Where a Skill can download or install things**

Installing a library at runtime or reaching the network is not something an Agent Skill can count on everywhere. A Skill is a directory of instructions and scripts that Claude runs in a code execution environment, and that environment has platform-specific limitations. Fetching from npm, PyPI or GitHub repositories works on claude.ai. The platform where Skills have neither network access nor the ability to install packages at runtime is the Claude API.